When a live artifact or a plugin works on your computer but not on the web or in Claude Mobile, check two things: whether the live artifact was created before August 19, 2026, and whether the plugin (a bundle of skills, connectors, and sub-agents) includes local MCP servers. Both cases fall under the desktop-only limitation of Claude Cowork, so they have to be used through the Claude Desktop app.